`AskUserQuestion`, `CodeHost`, `EndConversation`, `EnterPlanMode`, `propose_skills`, `ScheduleWakeup`, `WaitForMcpServers`, and `Workflow` are tools that Claude Code removes from every subagent other than a fork. Listing them in the subagent's `tools` field doesn't bring them back. `EndConversation` can end only the main conversation. Forks skip this filter and receive the exact tool pool of their parent conversation.